During a release freeze, a tech lead wants Claude Code to refuse certain steps outright, and reminders in chat feel too soft. Hooks, scripts that Claude Code runs automatically at lifecycle events, can stop an action by exiting with code 2 on an event that fires beforehand.

| Event | What exit code 2 blocks |
| :- | :- |
| `PreToolUse` | The tool call |
| `UserPromptSubmit` | The prompt |
| `UserPromptExpansion` | The expansion of a slash command |
| `PreCompact` | Compaction |
| `PreModelSwitch` | The model switch, with stderr shown to the user |
| `PreSkillShellCommand` | The shell command in a loading skill |

To keep teammates from changing models mid-session, she uses `PreModelSwitch` and writes the reason to stderr so they can read it. On `PreSkillShellCommand`, the skill itself isn't stopped: it loads without the blocked command's output.